**Anthropic checks our certificate before connecting, so it rotates the proxy's server certificate for us as well, doesn't it?**

No, those are separate duties with separate owners. For MCP tunnels on Claude Platform, a research preview feature that connects a workspace to private Model Context Protocol servers, Anthropic's part is validating your CA certificate before it connects to your proxy. The proxy is the routing component in your network that terminates inner TLS, the encryption layer running from Anthropic's back end to you.

The server certificate is yours to look after. Your organization manages it and is responsible for renewing it before it expires, so assign someone to track its expiry date.